**Entry formats in the `repositories` array**

The `repositories` array in the response of Get Bundle Repositories, a beta Claude API endpoint for Claude Tag Bundles, lists the GitHub repositories with write access as strings. An entry of the form `owner/repo`, such as `acme/api`, names one repository. An entry of the form `owner/*`, such as `acme-labs/*`, stands for every repository that Claude's GitHub App reaches in that GitHub organization. On a GitHub Enterprise host, the entry has `host/` in front.